**Q: Who sets `bid_decision_state` on the RFQ intake form?**

The skill sets only the starting value, and an estimator sets everything after it. The customer-inquiry-intake skill in the Claude for Manufacturing plugin emits its intake form the same way every time:

```
bid_decision_state: draft
```

Only an estimator moves the field to `confirmed` or `declined`, and the form records who did so and when. Claude is told never to emit a state other than `draft`. The skill explains that the gate belongs to the estimator, and that a form arriving at `quote-build`, the costing skill, already marked confirmed by the skill that wrote it is not a gate at all.